File expiry in the Claude Files API has a direct effect on the Messages API: a message that references an expired file fails. The reference is the `file_id` placed in a content block, and the expiry is the optional one set with `expires_in_seconds` at upload. Because that setting cannot be changed later, the lifetime chosen at upload should cover every request that will use the file.